**Running Claude Science next to your data**

Running Claude Science next to your data means running it on a Linux server or virtual machine that you control. Datasets then stay on your own infrastructure, with one exception: whatever Claude reads into the conversation. Claude's inference doesn't move to that server and continues to run on Anthropic's service. This option belongs to the Claude Science desktop app, which closed on December 16, 2026 (January 8, 2027 for Enterprise).